A Claude API response can begin with a thinking block, so taking the first element of `response.content` may not give you the reply text. Selecting the block by its type handles that case. The Python notebook "Generate synthetic test data for your prompt template", a Claude Cookbook recipe published on August 16, 2024, filters on `block.type == "text"` inside `next(...)` instead of indexing `content[0]`:

```python
import anthropic

CLIENT = anthropic.Anthropic()
MODEL_NAME = "claude-sonnet-5-5"

response = CLIENT.messages.create(
    max_tokens=8000,
    messages=[{"role": "user", "content": "Write one sample customer support question."}],
    model=MODEL_NAME,
)
message = next(block.text for block in response.content if block.type == "text")
```